**Two things that stall an AWS credential lookup**

Ingrid packages her team's tooling into a container. Claude Code works on her desktop, but inside the container it fails with `AWS default-chain credential resolve timed out`.

The message means the AWS default credential provider chain produced nothing within 60 seconds. Two causes are common:

* A `credential_process` command in the AWS profile, a helper that supplies credentials, is waiting for input it can't receive, such as an interactive prompt.
* The container or VM has an instance metadata service (IMDS) that never answers the chain's probe.

Ingrid's setup makes the second cause a candidate, and any helper command in the container's profile makes the first one a candidate too. She can run `aws sts get-caller-identity` inside the container, in the same shell and with the same `AWS_PROFILE`, to see whether the lookup hangs without Claude Code involved.